Someone writing a text-adventure game in Rust has opened a streaming request to Claude for the narrator's lines and now holds a `stream` value, unsure how to pull the pieces out of it. With the Claude API Rust SDK, a stream yields events one at a time, and the way to read them is a `while let` loop over `try_next()`:

```rust
let mut stream = client.messages().create_stream(params).accumulate().await?;
while let Some(event) = stream.try_next().await? {
    if let Some(text) = event.text_delta() {
        print!("{text}");
    }
}
```

Each pass awaits the next event. `Some(event)` runs the loop body, the loop ends when no event remains, and the `?` passes an error up to the caller. The stream is declared `let mut`. Inside the body, the game decides what to do with each event; this one prints the narrator's new text.